**`/login`, `/logout`, and `.credentials.json` in Claude Code**

`/login` and `/logout` are the commands through which Claude Code manages `.credentials.json`, the file that stores authentication credentials on Linux and Windows and, as a fallback, on macOS. That file is not the place to point Claude Code at a different API address. Routing requests through a custom API endpoint is done separately, by setting the `ANTHROPIC_BASE_URL` environment variable.